**Knowledge Graph Construction with Claude: an overview**

Anthropic's claude-cookbooks repository on GitHub has a Capabilities section, a collection of guides that each explore one capability of Claude in depth. One of these guides, Knowledge Graph Construction with Claude, lives in the `capabilities/knowledge_graph` directory. Its subject is how to take unstructured text and build a knowledge graph from it using Claude. A knowledge graph, often abbreviated KG, represents information as entities and the relations that connect them.

The guide applies Claude to four tasks that it calls the classical KG construction tasks. Named entity recognition finds the named things that a text mentions. Relation extraction identifies how those things are connected. Entity resolution decides when different mentions refer to the same entity. Entity summarization produces a description of an entity.

Three items make up the listed contents of the directory. The main tutorial notebook is `guide.ipynb`. The `data/` folder contains gold-standard triples for evaluation: a triple is a single graph statement that links two items through a relation, and "gold-standard" means that these triples serve as the reference answers. The `evaluation/` folder contains precision/recall scoring scripts. Precision measures how much of what a system extracted is correct, and recall measures how much of the correct material the system found. The instructions for running an evaluation are kept in a separate file, `evaluation/README.md`.